The Buffer plugin for Claude, which connects Claude to the Buffer social media scheduling tool, includes five tools for posts and one for post metrics. The post tools are:

```
create_post
edit_post
delete_post
get_post
list_posts
```

The metrics tool is:

```
get_aggregated_post_metrics
```

All six names appear in the tool list on Buffer's Claude Marketplace page, among tools for other parts of a Buffer account such as channels, ideas, templates and tags.